A venture investor has seen too many industry write-ups that quote an enormous market figure with no citation and no date. He wants to know whether an AI-drafted report would repeat the habit. The `sector-overview` skill in the market-researcher plugin of Anthropic's anthropics/financial-services repository gives Claude three instructions on this point. All market size data must be sourced, by citing the research firm or the methodology. The report should "Distinguish between TAM hype and realistic addressable market", where TAM is total addressable market. And because sector overviews age fast, Claude is told to note the date and flag data that may be stale. When reviewing a draft, he can check each market figure for a named firm or method, and look for the date and any staleness flags.